A property manager has two jobs before lunch. She needs to find the lease form that she set up months ago, and she has a new pet agreement, saved as a PDF, that tenants cannot yet sign electronically.

The DocuSeal plugin for Claude handles both. It lets users search their existing templates by name, so she can look up the lease by what she called it. For the pet agreement, the plugin lets users upload new PDFs to create signable forms with auto-detected fields, meaning the fields on the form are detected automatically. The plugin's Claude marketplace listing names `search_templates` and `create_template` among its tools. Once a template exists, DocuSeal also lets her send it for signing and track submission status through Claude.